`slack_parent_channel` is a settings level nested under `sources.environment_id`, `sources.guest_policy` and `sources.instructions` in the Anthropic Terraform provider's `anthropic_beta_claude_tag_slack_workspace` data source. Those `sources` members record where each setting's value comes from. In all three places the level holds one read-only string named `slack_channel_id`, and here that string is the parent channel's identifier, starting with `slch_`.

```
sources.environment_id.slack_parent_channel.slack_channel_id
sources.guest_policy.slack_parent_channel.slack_channel_id
sources.instructions.slack_parent_channel.slack_channel_id
```